Ineligibility for HIPAA and for zero data retention (ZDR) applies to three endpoints in the data handling terms of dynamic workflows. Dynamic workflows are the Claude Managed Agents beta feature through which an agent writes a program that runs many agents. The ZDR status makes an exception for self-hosted Managed Agents under Legacy ZDR. The endpoints are:

* `/v1/agents`
* `/v1/sessions`
* `/v1/environments`